After a week of letting Claude script its tool calls in batches, a data engineer is tired of typing a long variable in front of `claude` every morning. He added it to his repository's settings file instead, and nothing changed.

That result is expected. Claude Code ignores `CLAUDE_CODE_EXPERIMENTAL_CODE_MODE` in a project's settings files, so that a cloned repository can't turn on Code Mode for anyone. Code Mode is the experimental feature, off by default, in which Claude writes JavaScript that makes several tool calls in one step. To have it on for every new session, he saves this block in his user settings file, `~/.claude/settings.json`:

```json
{
  "env": {
    "CLAUDE_CODE_EXPERIMENTAL_CODE_MODE": "1"
  }
}
```

Then he starts `claude` in a terminal as usual.